**Q: New to this. What goes inside a basic hookify rule file?**

A simple rule for the hookify plugin is a markdown file with YAML frontmatter, the block between the `---` lines, followed by a message. The `/hookify` command uses this template:

```markdown
---
name: {rule-name}
enabled: true
event: {bash|file|stop|prompt|all}
pattern: {regex pattern}
action: {warn|block}
---

{Message to show Claude when rule triggers}
```

`name` identifies the rule and `enabled: true` turns it on. `event` takes one of `bash`, `file`, `stop`, `prompt` or `all`. `pattern` is a regular expression, and `action` is either `warn` or `block`. Whatever you write in the markdown body below the frontmatter is the message shown to Claude when the rule triggers.